**Decision Guide: Claude.ai or Claude Code for a Slowdown?**

This guide follows the recommendations in "Optimize code performance quickly," an Anthropic article from October 6, 2025.

**Is the type of problem still unknown?** Start with Claude.ai, which the article describes as a free web interface for any browser, with no setup required. Short snippets can be pasted there before any profiling environment or benchmark suite is built. The goal is to learn whether the issue is algorithmic, structural or configuration-related. The article says that Claude explains why the code is slow and how to fix it, whereas traditional profilers only show where time is spent. That answer informs the choice between a quick code change and a comprehensive architectural review.

**Is one slow function the suspect?** Claude.ai is again the recommendation. A paste can run from a few lines to a full function, and it returns complexity analysis with optimization recommendations.

**Is a plan already drafted?** The article suggests Claude.ai for validating an optimization approach, sharing ideas with others and getting second opinions on performance tradeoffs.

**Does the fix cross files or change the architecture?** Claude Code is the recommended tool. It is an agentic terminal coding tool that, per the article, analyzes project-wide performance patterns and makes optimizations directly across multiple files. Install it, then start it in the project:

```
npm install -g @anthropic-ai/claude-code
claude
```

**What does the conventional route involve?** The article describes incremental refactoring: optimizing database queries, implementing caching and refactoring algorithms. It credits this approach with minimizing deployment risk, and notes that it demands coordination across multiple engineers and extensive testing.